# Feature spec: a "searching tools" indicator for a chat interface built on the Claude Messages API

**Context.** The chat app streams responses and uses the regex variant of tool search, the server-side tool through which Claude finds definitions marked `defer_loading: true`. The stream goes quiet while a search runs, and the interface should explain that gap.

**Requirement 1: show the indicator.** It turns on at a `content_block_start` event whose block has type `server_tool_use` and the search tool's name:

```json
{"type": "content_block_start", "index": 1, "content_block": {"type": "server_tool_use", "id": "srvtoolu_xyz789", "name": "tool_search_tool_regex"}}
```

**Requirement 2: collect the pattern.** The search input follows in `content_block_delta`, as `partial_json` in a delta of type `input_json_delta`. The app stores it under the block's `id`.

**Requirement 3: tolerate the pause.** The indicator stays on while the search runs.

**Requirement 4: hide the indicator.** Results come in the `content_block_start` event of a separate block of type `tool_search_tool_result`, matched by `tool_use_id` to the `srvtoolu_...` ID. On success its `content` is a `tool_search_tool_search_result`, and the app reads `tool_name` from each `tool_reference` in `tool_references`. Claude then carries on with those tools.

**Requirement 5: assume no fixed result count.** A search yields up to 5 matches by default, but Claude can set `limit` in the search input to any integer from 1 to 10,000. An empty `tool_references` array means nothing matched and is not an error. The catalog itself is capped at 10,000 deferred tools for each request.

**Requirement 6: feed the catalog owners.** Each pattern is recorded next to the tools it discovered. Owners use these records to make descriptions clearer and to add the keywords that users choose when describing their tasks.